**Getting an MCP server's structured data (TypeScript Agent SDK)**

An app that needs the structured data an MCP server sent back finds it on the user message carrying the tool's `tool_result` block. For such tools, the TypeScript Agent SDK makes `tool_use_result` an object with two relevant members. The `McpOutput` value lives under `content`, and the server's structured payload lives under `structuredContent`. The payload is not included on results that come from subagents.

```typescript
function serverPayload(message: SDKUserMessage): unknown {
  const result = message.tool_use_result as { structuredContent?: unknown } | undefined;
  return result?.structuredContent;
}
```